`default_config` on the `agent_toolset_20260401` toolset sets the baseline for an agent's tools in Claude Managed Agents (beta), and `configs` adjusts individual tools by name. Setting `"enabled": False` in `default_config` turns the toolset off. Enabling just `read`, `glob` and `grep` in `configs` then produces a read-only specialist, such as a code reviewer in a multiagent session. Pass this as the `tools` argument of `client.beta.agents.create` in the Python SDK:

```python
tools=[{"type": "agent_toolset_20260401",
        "default_config": {"enabled": False, "permission_policy": {"type": "auto"}},
        "configs": [{"name": n, "enabled": True} for n in ("read", "glob", "grep")]}]
```